`safeguards-data/slab/` is the path, under your organization's folder, that shows whether Sealed Safety Data reaches a Cloud Storage bucket for Enterprise Frontier Safeguards (EFS, beta). After sending test requests, list it with the `bucket_name` and `organization_id` values from your apply command:

```bash
gcloud storage ls gs://<bucket_name>/<organization_id>/safeguards-data/slab/
```

Finding objects tells you about Sealed Safety Data alone, and says nothing about Transcripts or Safety Cases. Contact your Anthropic account team if the command still stops with "One or more URLs matched no objects."